**Setting up Ankra's pull request review and safety modes**

An AI code review on every pull request, shaped by rules written per repository, is one feature of Ankra's AI Gateway. Another is a choice of Ask/Agent safety mode for each connection. The gateway works across Slack, Microsoft Teams, GitHub, GitLab and Bitbucket, and Claude users configure it with the `ankra-ai-gateway` skill that ships in the Ankra plugin on the Claude marketplace.